**Q: My understanding is that the Clear Street plugin for Claude has a screener as well as a plain search, plus something for option contracts. Can you confirm?**

That is correct, going by the tool names on the Clear Street plugin's Claude marketplace listing. It includes both `search_instruments` and `screen_instruments`, and option contracts have their own tool, `get_option_contracts`. Two more tools for looking up instruments are listed: `get_instruments` and `get_instrument_by_id`. "Instrument" is the word these tool names use for the things being researched, and the plugin's tagline is "Research and Analyze Stocks and Options." The listing shows the names without screening criteria or other parameters.